**`/v1/organizations/me` succeeds, every other org endpoint fails**

*My workspace key clearly authenticates, since that one call returns fine. So why can't it list invites?*

You've hit the single exception. Workspace-scoped API keys don't work on Anthropic's Admin API endpoints, apart from `GET /v1/organizations/me`, so success there says nothing about the rest.

For organization management, use an Admin API key (`sk-ant-admin...`), an organization-scoped API key linked to a user or service account, or an `org:admin` OAuth token.

The boundary runs the other way as well: an Admin API key, or a token with only the `org:admin` scope, doesn't work on the Messages API. Swapping one of those in for your workspace key would break the code that sends messages to Claude.